**Troubleshooting: I shared business data with an AI tool that I meant to keep private**

*Symptom.* You gave an AI tool a business document, such as a customer feedback summary, and then noticed that it still contained customer names or contact details.

*Why it matters.* Some AI tools use your inputs to train future models. Claude Academy's AI Fluency for Small Businesses course points to this as a new privacy consideration that AI introduces, and it teaches owners to judge tools by their data handling policies.

*Immediate fix.* The course says to act fast when something goes wrong:

1. Delete the conversation.
2. Request data deletion.

*Likely cause.* The document was shared without its identifying details being removed first.

*Prevention.* The course recommends a data hygiene routine to run before any document reaches an AI tool.

Start by reading the document and marking everything you wouldn't want outside your business. The categories to look for include names, contact details, payment information, and proprietary pricing.

Next, make a copy and clean the copy:

| Detail | Treatment |
|---|---|
| Customer or vendor names | Replace with placeholders such as "Customer A" or "Vendor X" |
| Exact figures | Remove them if they aren't needed |
| Contact information | Delete it entirely |

Share the stripped copy with the tool. A feedback summary prepared this way keeps the comments that you want analyzed, while the people who wrote them appear only as Customer A, Customer B, and so on.

*Also check.* If you haven't yet read the data handling policy of the tool involved, read it before the next upload and look for whether inputs are used to train future models.